`BetaPluginMarketplaceSource` is a type defined in the Plugin Marketplaces reference of the Claude API, one of its beta organization pages. It is a string type limited to five values: `"directory"`, `"github"`, `"gitlab"`, `"manual"` and `"public_git"`. The reference's signature spells out the first three and abbreviates the remaining two:

```
BetaPluginMarketplaceSource = "directory" or "github" or "gitlab" or 2 more
```

The "2 more" are `"manual"` and `"public_git"`.